**Capabilities page: allowing Console API keys**

The **Capabilities** page is where you allow your Claude Console organization, or every organization, so that Console API keys can be used in Claude Code cloud sessions. Its location depends on the plan:

* **Pro, Max, and Ultra**: **Settings > Capabilities** (claude.ai/settings/capabilities)
* **Team and Enterprise**: **Organization settings > Capabilities** (claude.ai/admin-settings/capabilities), where an Owner makes the change

Run the program outside the session if the page doesn't let you allow organizations, or if the calls still fail.